**Checking the latest pipeline or rolling back a deployment from a chat**

Someone in the middle of a conversation with Claude may want to know the latest pipeline status for a project, or may decide that a deployment should be rolled back. Both can be requested of Claude in that same conversation once the CircleCI connector from the Claude marketplace has been added. Among the tools listed for the connector is `rollback_deploy_component`.